A contractor who has just taken over a scheduling tool wants to connect it to Zoom, and she does not know which ways of proving identity to Zoom's API exist or where to read about them in one place.

The Zoom plugin for Claude, found at `partner-built/zoom-plugin` in Anthropic's `knowledge-work-plugins` GitHub repository, carries an Authentication Guide among the references of its rest-api skill. The file is `skills/rest-api/references/authentication.md`. It covers three Zoom API authentication methods: User OAuth 2.0, Server-to-Server OAuth, and JWT, which the guide labels legacy. Zoom's APIs support several methods because use cases differ, so the guide pairs each method with its use case and token lifetime and then walks through the setup and token requests for the OAuth methods.